**Frontmatter and body: what Claude returns when asked for a Skill**

Frontmatter and body content are the two parts of the `SKILL.md` file that defines an Agent Skill, and Claude generates both when a developer asks it to create a Skill. Claude models handle the Skill format and structure natively, so the result is properly structured. The request needs no special system prompt, and it needs no "writing skills" skill, that is, a separate Skill that explains how to author Skills.